**Q: Can I skip the browser sign-in for the Claude API altogether? And would the SDK and the `ant` CLI each need separate configuration?**

You can skip it by using an API key, the alternative to signing in with `ant auth login`. Create a key, then put it in an environment variable:

```bash
export ANTHROPIC_API_KEY="sk-ant-..."
```

One variable serves both tools, because the Claude SDK and Anthropic's `ant` CLI each read `ANTHROPIC_API_KEY` automatically. Keep in mind that this `export` applies only to the current shell session, so a new terminal won't have the key. Setting it for every new shell, or on Windows, is covered under API key on the CLI authentication options page. For local development, CLI sign-in remains the recommended method.